A field technician named Tobias is being sent to another city for a nine-day equipment installation with two colleagues. The company has capped what they can spend per night, and the three of them want to share one place close to the job site. Scrolling through every rental in the city would waste an evening.

Airbnb Search & Listings, a Desktop Extension in the Claude plugin marketplace, addresses this because its searches can be narrowed. According to its listing, it searches Airbnb with filters that include location, dates, guest count, price range and more. Each of Tobias's constraints matches one of those filters: the city for location, the nine days for dates, three for guest count, and the company's nightly cap for price range.